**Fix the request, fix the ID, or try again**

Error handling around a link lookup branches on the status code. Fixing the request is the answer to `400`: either the beta header was omitted or `oauth_app_id` doesn't have the form of a client ID. Questioning the stored `uprof_…` ID fits `404`, which says that no such user profile exists. Retrying with backoff is the response to `503`. The call in question is the Linked billing status check, `GET /v1/user_profiles/{id}`, in Claude Platform OAuth, whose endpoints, parameters, and behavior can change during its beta.